Storyboards from last spring still sit in the session folders of an animation studio's scripting agent, and the studio is about to shut that agent down. It wonders whether older sessions are spared. The agent runs on self-hosted Claude Managed Agents, installed on Kubernetes with the two Helm charts.

They aren't spared. Uninstalling the stack deletes the `cma` and `cma-server` namespaces along with everything inside them: Secrets, the sessions' `/workspace` volumes, and any database placed there. Each session loses its files regardless of age, so the studio has to copy out what it needs before starting.

Two things survive. A database outside those two namespaces isn't touched. And when the storage class has the reclaim policy `Retain`, the disks behind the deleted volumes remain until someone deletes them.